**We've had a trick for ages: spell a header as `X-Tag` once and `x-tag` once, and both lines get sent. After upgrading the `anthropic` Python package to 1.x only one value arrives. Bug?**

That is the intended 1.x behaviour. Header names are now matched case-insensitively, so `X-Tag` and `x-tag` are the same header and the later entry replaces the earlier one. To deliver both values, join them with a comma under a single name:

```python
# Before: relied on both lines being sent
headers = {"X-Tag": "alpha", "x-tag": "beta"}

# After: one comma-joined value
headers = {"X-Tag": "alpha,beta"}
client = client.with_options(default_headers=headers)
```

Check `extra_headers`, `default_headers` and `ANTHROPIC_CUSTOM_HEADERS` for the same trick, since all of them are merged this way. Duplicate casings only matter where you depended on both lines going out.